**Q: An older snippet I found for the Zoom Video SDK for Web calls `renderVideo()`. That's still fine to use, right?**

No. The video-rendering guide in the Zoom plugin, a partner-built Claude plugin in Anthropic's knowledge-work-plugins repository, makes this its critical rule: "NEVER use `renderVideo()` - it's deprecated. Always use `attachVideo()`." Wherever the old snippet draws a participant with `renderVideo()`, use `attachVideo()` on the media stream instead, passing the user's ID and a quality level:

```javascript
const element = await stream.attachVideo(userId, VideoQuality.Video_360P);
```

Here `stream` is the object returned by `client.getMediaStream()`, and the call gives you an element to add to your page. The rule carries no exceptions in the guide, whose examples for local and remote video all use `attachVideo()`.